**Q: One of our internal MCP servers only speaks HTTPS. Is changing the route to `https://` in the MCP Tunnels gateway enough?**

One more setting is needed. For `https://` routes, the MCP Gateway in MCP Tunnels (private beta) must be told which certificate authorities to trust for the upstream connection, and neither option is active by default. Set at least one of these:

- `upstream.tls.ca_file`: a CA bundle for validating upstream TLS. It has no default.
- `upstream.tls.include_system_cas`: trusts the system CA bundle for upstream TLS. It defaults to `false`.

```yaml
upstream:
  tls:
    include_system_cas: true
```

These fields are different from the top-level `tls.cert_file` and `tls.key_file`, which are the paths to the gateway's own certificate and private key.